A museum's audio-guide script writer resends refused requests to a second Claude model. Its logs show a pile of 400 responses, and the developer can't tell which ones to blame on the cost-saving token attached to each retry.

That token belongs to fallback credit, a Claude Platform beta (`fallback-credit-2026-07-01`) that credits a retry for what the refusing model read from its cache. The first words of the error message settle the question:

- A message starting with `fallback_credit_token:` is about the token, for example `fallback_credit_token: has expired; retry without it`.
- A 400 with no such prefix comes from the fallback model's own validation of the request.

Status code alone won't separate the two, because token errors are normally 400 `invalid_request_error` responses as well. A documented exception is `fallback_credit_token: redemption temporarily unavailable`, which arrives as a 529 `overloaded_error`.